`for await...of` appears with just one of the four Files API management methods in the Claude API TypeScript SDK examples: `client.files.list()`. The remaining three, `retrieveMetadata`, `delete` and `download`, each act on a single file ID and are preceded by an ordinary `await`. All four live on `client.files` in SDK 0.119.0 or later, with no beta header.

```typescript
for await (const f of client.files.list()) {
  console.log(f.id);
}

const meta = await client.files.retrieveMetadata("file_011CNha8iCJcU1wXNR6q4V8w");
const response = await client.files.download("file_011CNha8iCJcU1wXNR6q4V8w");
await client.files.delete("file_011CNha8iCJcU1wXNR6q4V8w");
```